**Reviewing our request template for Claude: it turns thinking off and includes the `thinking-display-titles-2026-12-01` beta header. How do ZDR and HIPAA eligibility apply to each part?**

They apply differently. Turning off thinking, on `/v1/messages` with the `thinking` parameter, is eligible for zero data retention (ZDR), with restrictions applying to Covered Models, and it is HIPAA eligible. Thinking titles are the exception on the HIPAA side: they aren't HIPAA eligible. When a request from a HIPAA-enabled organization carries the `thinking-display-titles-2026-12-01` beta header, the Messages API returns a 400 error. If the template will be used by a HIPAA-enabled organization, remove that header; the thinking-off setting itself can stay, on a model that accepts it.